TLS interception at a forward proxy comes in two supported forms for MCP tunnels in Claude Enterprise. In the first, the tunnel client (`tunnel-client`) is exempted, so its connections to `elm.relay.anthropic.com` and `maple.relay.anthropic.com` pass without inspection. In the second, the forward proxy inspects all of the tunnel stack's connections to Anthropic. Full inspection carries a security cost: the forward proxy can then read both tokens, the connect token and the setup token, and it can send requests of its own to your MCP servers.